**I want to fetch a Zoom meeting and also grab its recordings, but only if the token allows it. I'd hate for the whole thing to blow up over recordings. Does the Zoom plugin for Claude have an example like that?**

It does. The plugin's authorization-patterns reference has a chain called `meetingWithOptionalRecording`, written for its `executeWithDegradation` function, which skips optional steps that the token can't cover:

```javascript
const meetingWithOptionalRecording = [
  {
    name: 'getMeeting',
    required: true,
    requiredScopes: ['meeting:read'],
    execute: async (token) => getMeetingDetails(meetingId, token)
  },
  {
    name: 'getRecordings',
    required: false, // Optional - won't fail chain
    requiredScopes: ['recording:read'],
    execute: async (token, prev) => {
      const meeting = prev.find(r => r.name === 'getMeeting').data;
      return getRecordings(meeting.uuid, token);
    }
  }
];
```

`getMeeting` is required and needs `meeting:read`. `getRecordings` is optional and needs `recording:read`; it finds the `getMeeting` result among the previous results and passes along the meeting's `uuid`. A missing `recording:read` scope skips only that step.